**`block["media_type"].startswith(...)` threw on `None` in my Python hook server. Which fields can I use without a null check?**

Very few. In the content blocks that Inference hooks (Claude Enterprise only) send to your AI security server, the fields that won't be `null` are `type`, a `text` block's `text`, and a `tool_result` block's `content` and `is_error`. Others, including `media_type` and `tool_name`, can be `null` when the value isn't known.

```python
media_type = block.get("media_type") or ""
tool_info = block.get("tool_info")  # missing outside tool call frames
```

`tool_info` follows its own rule. It is never `null`: it is present on `tool_use` blocks in tool call frames and left out everywhere else, so test whether the key exists.